**Q: Instability index above 40 means reject, correct?**

No, at least by the guidance in the binder-gauntlet back-tests page from Anthropic's `anthropics/life-sciences` repository. The index, a descriptor computed from sequence, has a textbook cut-off of 40, but ten of the sixteen marketed or clinical reference proteins exceeded it. Their values ranged from 11.5 to 65.1, and across all 24 references the range was 7.5 to 65.1. A rule that rejected everything above 40 would have flagged most of those sixteen proteins. The page's instruction is: "Show it because reviewers ask; do not act on it."